# Four misconceptions about Linked billing tokens

Linked billing, in the Claude Platform OAuth beta, lets an app call Claude with a customer's own OAuth access token, which can bill only that customer. These four beliefs sound reasonable and are wrong.

**"A suspension ended, so every held connection can refresh again."** In the refresh pattern, `on_hold` marks a connection whose refresh token might already have been used. Clear it after a suspension only where `hold_reason` equals `invalid_grant`. Any other reason, such as `lost`, keeps the hold. Look for `onHold` and `holdReason` in TypeScript, Java and PHP code, and for `OnHold` and `HoldReason` in C# and Go code.

**"Every Anthropic SDK recovers by itself when a refreshed token replaces the old one."** The earlier token starts getting `401` within a few minutes of a refresh. The TypeScript and C# SDKs, used on their own with a sandbox's credentials file, let that request fail. The remedy is one more send, because the following request carries the new token.

**"Overwriting the sandbox's token file in place is fine."** The agent could read it halfway through. Write a new file with mode `0600` inside a `credentials` directory with mode `0700`, then rename it over the old file.

**"As long as the customer's token is on the request, only that customer can be billed."** A client that attaches an API key as well has its request authenticated by the key, and the limit to one customer is gone. The Models endpoints differ: they can refuse a request that has both. Unset `ANTHROPIC_API_KEY` wherever a customer's token is in use.